For an analysis to be reproducible, its write-up records the inputs and terms precisely. A time period is given with its start date, end date and timezone, a segment with the exact rule for membership, and a metric with its exact calculation. Tables are listed with an "as of" date and files with their origin, as in `- File: [filename] (source: [where it came from])`. These entries fill the Definitions and Data Sources parts of the documentation template in `/validate-data`, a skill of Anthropic's Data Analyst plugin.